# Worked Example: From a Role ID to a Readable Label

Suppose a developer has the string `rbac_role_01SGBg3kEnZrdsVR2QmyJbvD` and wants to show a person what role it stands for. The Claude API call that fits is Get Compliance Role, which retrieves a single role of an organization through `GET /v1/compliance/organizations/{org_uuid}/roles/{role_id}`. The developer places the organization's UUID and the role string into the path and sends the request.

Take Anthropic's sample 200 response as the reply:

```json
{
  "id": "rbac_role_01SGBg3kEnZrdsVR2QmyJbvD",
  "created_at": "2025-03-12T18:22:41.123456Z",
  "description": "Full administrative access to organization settings and members",
  "name": "Organization Admin",
  "updated_at": "2025-03-14T09:05:17.456789Z"
}
```

Each field contributes something to the label.

The `id` string is the role identifier. It is a tagged ID, recognizable by the `rbac_role_` prefix, and here it equals the value that the developer started with.

For the heading, the developer uses `name`, the role name string, which is "Organization Admin". The line beneath comes from `description`, the role description string: "Full administrative access to organization settings and members".

Two RFC 3339 date-time strings supply the history. According to `created_at`, the role was created on 12 March 2025, and `updated_at` puts its last update on 14 March 2025.

The finished label could read: "Organization Admin. Full administrative access to organization settings and members. Created 12 March 2025, last updated 14 March 2025."

Both timestamps happen to be filled in here, but `created_at` and `updated_at` may each be null. The display code should drop or replace the matching phrase when a timestamp is null.